**Q: One of our platform's customers builds a product on Claude and serves it to their own clients. If we onboard them to Enterprise Frontier Safeguards, are those clients covered as well?**

Not through the onboarding steps. For a customer who serves Claude to customers of their own, those steps can provide Enterprise Frontier Safeguards (EFS) for that customer's internal use and nothing beyond it. If your customer is eligible and wants EFS, have them identify which of their requests are internal, so that you can route those through a workspace with EFS on. Whether their clients can get EFS is something to raise with your Anthropic account team.